**Q: We have tests that compare the listing of a Managed Agents memory store against a fixture. Is the order dependable, and does the header we send affect it?**

The order is dependable. In Claude Managed Agents, where memory stores are in beta, this endpoint lists the memories (the path-addressed text documents) in a store:

```
GET /v1/memory_stores/{memory_store_id}/memories
```

Results arrive in a stable order that the server defines. The endpoint accepts `path_prefix` and `depth`, and both apply identically under either beta header, `managed-agents-2026-04-01` or `agent-memory-2026-07-22`. The ordering is the same under each as well.

Send just one of them, because a memory store request with both headers returns a `400` error. On Amazon Bedrock, the one to send is `managed-agents-2026-04-01`.